Answers from a tax-season bookkeeping assistant sometimes seem to lose the thread between turns. The developer suspects that Claude Fable 5.1's thinking blocks, its reasoning from previous turns, are being discarded, and has been comparing logs by hand to guess when.

A beta header described in the September 1, 2026 release removes the guessing. Requests that send `thinking-binding-controls-2026-08-01` get dropped thinking blocks reported in a response field named `input_transformations`, which the app can log.

The header also gives control over one failure. On Claude Fable 5.1, the API checks that nothing before a replayed thinking block has changed, meaning `system`, `tools`, or an earlier message. With the header, the developer can set `prefix_mismatch_behavior` to either reject or drop the blocks that fail this check, and then read `input_transformations` to see which blocks were dropped.